While storing a ticketing system's key so Claude can use it from Slack, a DevOps contractor watches his request time out. He doesn't know whether it was saved, and he also wonders whether a successful save would prove he pasted the key correctly.

The call is Create Bundle Credential, which adds a credential to a Claude Tag Bundle (the package attached to Slack channels or workspaces) through the beta Organization API:

```
POST /v1/organizations/claude_tag/bundles/{bundle_id}/credentials
```

After a timeout or a 5xx error, he can send the same request again. If the credential was stored the first time, the retry returns 409, which settles his first question.

A successful save says nothing about the key's validity, because the secret is not tried against the service. He can't read it back to check for a typo either, since no response returns it.